An OpenAI SDK request that sends `0.9` as a sampling value can fail once it is aimed at Claude. In Anthropic's OpenAI SDK compatibility layer, the field `top_p` reaches the model unchanged, and Claude Mythos Preview as well as Claude 4.7 and later models accept only the default, `0.99`; anything else draws a 400 error. Leaving the field out avoids that. Pairing it with `temperature` in one request is a second cause of a 400 error, so `top_p` and `temperature` should not be set together.